**Q: After I disable a key, will its status say "disabled"? My script checks for that string and I want to be sure.**

No, `"disabled"` is not one of the values. In the Claude API, the `APIKey` object that describes an API key has a `status` field with four possible values: `"active"`, `"archived"`, `"expired"` and `"inactive"`.

A key turned off through the Disable API Key endpoint, `POST /v1/organizations/api_keys/{api_key_id}/disable`, gets the status `"inactive"`, and requests that use it are refused until it is enabled again. Change your script to compare against `"inactive"`, and treat `"archived"` and `"expired"` as separate values.